Linked billing, a beta feature of Claude Platform OAuth, sends the charge for customer-paid Claude API requests to the customer's Claude organization. The developer's back end marks which requests the customer pays for, and Anthropic bills those to the customer's organization rather than the developer's. The rates applied are the customer's own. How customers are charged is set out in the [Linked Billing Beta Terms](https://www.anthropic.com/legal/linked-billing-terms).